**Q: Our internal MCP server has no auth, since it's only reachable inside our network. Can I put it behind a Claude Enterprise tunnel as is?**

No. An MCP server reached through a Claude Enterprise MCP tunnel has to require OAuth, and sitting on a private network doesn't replace that condition. Add OAuth before you connect it.

There are three conditions in total. The server must use the Streamable HTTP transport, it must require OAuth, and it must fit within the limits for MCP servers. A server on a different transport needs to move to Streamable HTTP first. Review each server that you plan to add as a connector against all three points before deploying the tunnel stack with Docker Compose.